Validation code that rejects Claude's reasoning blocks for having no readable text would throw away good data. In the Claude API, what a thinking block needs is a signature, the encrypted form of the full thinking, and it can do without text. Blank text isn't limited to `display: "omitted"` either. Under `"summarized"`, `"updates"` or `"titles"`, the `thinking` field can equally come back as an empty string.